Tracing a weak result to a specific prompt, a context issue or a retrieval gap, instead of staring at an aggregate score, takes an evaluation framework that is built early, is granular and isolates variables. Teams that skip it spend more time debugging than building, warns Matthew Mazzanti, Software Engineering Manager at Carta Healthcare. A first question for such teams is whether the model has been given what it needs to reason or has been left to work things out from whatever happens to be available. That suggestion, reported by Anthropic in April 2026, is from his colleague Hannah Glaser.